Every hour, a ski-resort chatbot rewrites one line of its top-level system prompt with the current snow depth. After each update, ongoing Claude API conversations show large prompt-cache writes.

Editing the top-level system prompt keeps only the tools cache. The system cache and the messages cache are both lost, so each guest's history gets written again. Changing `speed`, or toggling web search or citations, has the same effect, so those settings are best held steady too.

The update can instead go into `messages[]` after the cached prefix:

```json
{"role": "system", "content": "Snow depth at the summit is now 140 cm."}
```

This form needs no beta header. It is available on Claude Opus 5.6, 5.5, 5 and 4.8, Claude Fable 5.2, 5.1 and 5, Claude Mythos 5.2, 5.1 and 5, Claude Sonnet 5.6 and 5.5, and Claude Haiku 5.5.